An analyst covering cloud partnerships asks why a software vendor would care which platform delivers its AI model, as long as the model is the same. Tabnine, an AI coding assistant, shows one reason. It uses Claude in Amazon Bedrock, and Anthropic's case study says access to Claude there was key to Tabnine's choice. Two benefits are given. Running Claude in Amazon Bedrock enables Tabnine to comply with its customers' security practices. Partnering with a trusted infrastructure provider also gives customers additional peace of mind, and the study lists helping with compliance and assuring customers their data is safe among Tabnine's results. For the analyst, the delivery platform mattered to Tabnine because of what its customers expect around security.